# Lab Exercise: Complete the Final Request of a Claude Async Conversation

**Setup.** With async tools on the Claude API, a slow call gets a running result at once and a late result afterward. This Python SDK call is request 3 of 3, and it carries the history that the loop built across the earlier requests. `run_tests_tool` is the definition of a custom tool named `run_tests`.

```python
response = client.messages.create(
    model="claude-opus-5-6",
    max_tokens=1024,
    tools=[run_tests_tool, {"type": "wait_20261101", "name": "wait"}],
    messages=history + [last_message],
)
```

`history` holds the user's task, Claude's `run_tests` call `toolu_01`, its result with `"status": "running"`, and Claude's text plus its `wait` call `toolu_02`.

**Task 1.** The tests have finished. Write `last_message`.

```python
last_message = {
    "role": "user",
    "content": [
        {"type": "tool_result", "tool_use_id": "toolu_02", "content": "A result arrived."},
        {"type": "tool_result", "tool_use_id": "toolu_01",
         "content": "227 passed, 1 failed: test_login"},
    ],
}
```

The late result for `toolu_01` is final, so it omits `status`.

**Task 2.** Suppose the late result were a 40-line log. What would the API's per-line additions cost?

Between 40 and 80 input tokens, at one or two tokens a line. All the short text that the API adds to running and late results counts as input. The short system prompt paragraph that the API might add when the wait tool is present is different: it takes context window space but isn't counted toward input tokens.

**Task 3.** A classmate proposes trusting any result that quotes the short reference that the API gave the async call. Evaluate the idea.

It fails. The reference can appear in Claude's responses or thinking, where any reader, such as an end user, can see it. It doesn't show that a result is real.